**Routing between Sonnet and Opus while keeping spans**

An application sends routine prompts to `claude-sonnet-4-6` and harder ones to `claude-opus-4-8`, and its owners want spans for both routes. Each model is supported. The Sonnet route could also use `claude-sonnet-5`, `claude-sonnet-5-5` or `claude-sonnet-5-6`. The Opus route could use `claude-opus-4-5-20251101`, `claude-opus-4-6`, `claude-opus-4-7`, `claude-opus-5`, `claude-opus-5-5` or `claude-opus-5-6`. All of them are supported models for OpenTelemetry tracing in the Anthropic SDK.